Someone holding the Admin role in a Claude organization cannot decide which Slack channels Claude works in or what access it gets there. Those steps require a Primary Owner or Owner, who follows the Claude app's installation by provisioning Claude's identity, hooking up tools and repositories, and picking channels. Everyone else can use a prepared channel with no personal configuration. This is how Claude Tag, a beta Slack feature for Team and Enterprise plans, gets set up.